An on-call site reliability engineer is planning for the moment the managed Postgres database fails over. She doesn't want the service that signs developers in to Claude Code to start failing its health check during that window.

Claude apps gateway has a setting for this in the `store` block of `gateway.yaml`: `store.readiness_grace_seconds` keeps the gateway passing its readiness probe through a Cloud SQL failover. The Google Cloud worked example, which is not a supported production deployment, shows the value `300` but leaves the line commented out, so she has to uncomment it for that value to apply:

```yaml
store:
  postgres_url: ${GATEWAY_POSTGRES_URL}
  readiness_grace_seconds: 300
```

The `postgres_url` line above uses the Cloud Run environment-variable form. On GKE it is `${file:/secrets/postgres-url}`.